**Q: Checking that I have the sequence right for Claude Enterprise inference hooks: Claude waits for our server's answer before it generates anything?**

Yes, that is the order Anthropic describes. Before the model starts generating, Claude sends the prompt and its surrounding context to the organization's security server. The server returns a verdict, either allow or deny, and Claude proceeds only once it has one. Note that the server receives the context around the prompt as well as the prompt itself. Organizations can also customize timeouts and failure-policy tolerance. Inference hooks is Anthropic's inline data loss prevention feature, announced on August 5, 2026, and made available in beta to Claude Enterprise customers.